**Drafting a prompt and testing it**

Measuring Claude's performance on key metrics calls for an evaluation system, the topic of the March 2024 Claude Cookbook recipe "Building evals". Synthetic test cases for evaluating and improving a prompt template come from "Generate synthetic test data for your prompt template", dated August 2024. A developer stuck earlier, facing a blank page with no prompt written, can have a starting prompt generated by a Cookbook tool from March 2024 called Metaprompt.